**The multi-turn conversation flow in the Anthropic API**

A multi-turn conversation with Claude through the Anthropic API follows four steps:

1. Send the initial user message to Claude.
2. Take Claude's response and add it to your message list as an assistant message.
3. Add the follow-up question to the list as another user message.
4. Send the entire conversation history to Claude.

The message list lives in the application's code, because the API stores no messages between requests. An assistant message is an entry in that list holding one of Claude's replies.